An office manager at a veterinary clinic group spends every Monday morning in an old scheduling program, opening each branch's calendar and saving a weekly report. She asked a developer to automate the chore, and he found nothing to connect to: the program offers only windows and buttons, with no API at all.

Computer use, a capability available through Anthropic's Messages API, fits this case. Ordinary tools give Claude something to call, and an app with no API leaves them with nothing to reach. Computer use lets Claude operate the program through its windows and buttons, the way a person would. Claude looks at screenshots of the desktop and decides what to click and which text to type. The developer's program, which calls the Messages API, performs those clicks and keystrokes and returns the results to Claude.